**Q: Brevity cap in a Claude API prompt: free money?**

No. A brevity cap, an instruction limiting how long replies may be, saves money because the replies get shorter. That makes it a tradeoff against reply quality, and whoever owns the product should see it as one. Whenever you report the cost saving, put the change in median reply length next to it. A reviewer who sees only the saving might assume the same answers became cheaper, when users are in fact receiving less text. With both numbers from your own eval side by side, the owner can decide whether the shorter replies are acceptable for the app.